pypdf is a Python library for PDF files with over 20 years of development and more than 50,000 lines of code. According to Anthropic's customer story about Wiz, the cloud security company used Claude Code to migrate pypdf into an 18,413-line Go codebase. The work took roughly 20 hours, split into 10 hours of active development and 10 hours of testing. Done manually, the project was estimated at two to three months of a highly specialized engineer's time.